**Shift+Enter on a new laptop, without editing terminal files**

Setting up a new laptop, Rafael finds an old note to himself: edit the terminal's config file so that Shift+Enter works in Claude Code. He now uses Ghostty, his teammate uses Kitty, and neither wants to maintain custom key mappings.

The note is out of date for both of them. Claude Code 2.1.0, released January 7, 2026, changed Shift+Enter to work out of the box, without modifying terminal configs, in four terminals:

- iTerm2
- WezTerm
- Ghostty
- Kitty

Rafael installs Claude Code, checks with `claude --version` that it is 2.1.0 or later, and presses Shift+Enter at the prompt with his Ghostty config untouched. His teammate does the same in Kitty. The change named only these four terminals, so a colleague who works in a different one should not assume from this release that the same holds there.